**Q: My dataset is huge and I hit memory errors in regular RAM, not on the GPU, when working with scvi-tools. Any options?**

The scvi-tools troubleshooting guide in Anthropic's bio-research plugin suggests three approaches when a dataset is too large for system RAM. One is subsampling for initial exploration, and its example draws 50,000 random cells without replacement. Another is opening the file in AnnData's backed mode by passing `backed='r'` to `sc.read_h5ad`. The third is reducing the gene count aggressively by keeping only the genes flagged as highly variable.

```python
# Subsample for initial exploration
adata_sample = adata[np.random.choice(adata.n_obs, 50000, replace=False)].copy()

# Use backed mode for AnnData
adata = sc.read_h5ad("large_data.h5ad", backed='r')

# Reduce gene count aggressively
adata = adata[:, adata.var['highly_variable']].copy()
```